**Q: I saw "Vuetify MCP" on the Claude marketplace. Is that a community project someone threw together, or is it the real thing?**

It is the official one. Vuetify MCP, as listed on the Claude marketplace, is the official hosted Model Context Protocol (MCP) server for the Vuetify ecosystem. The listing's tagline reads "Official Vuetify docs, APIs, and bins for AI agents." Because it is hosted, an MCP client such as Claude connects to the server at its hosted endpoint, https://mcp.vuetifyjs.com/mcp. The marketplace page offers an "Add to Claude" button for it.